**Registering before the bucket exists**

Creating the Amazon S3 bucket does not have to come first. For Enterprise Frontier Safeguards customer-owned storage, currently in beta, you can submit the planned bucket's details ahead of creation, and the Claude Console then fills in your setup file from them. The step that submits those details is the Admin API registration, which produces an External Storage: Anthropic's record of the bucket, distinct from the bucket itself.